**Q: Our app decides for itself when to ask Claude Opus 5.6 to summarize a long chat, using on-demand compaction. Where does the higher output limit go?**

Put it on the request that asks for the summary. With on-demand compaction (compaction is a beta feature of the Claude API), that request should carry a `max_tokens` of at least 16,000. At `xhigh` or `max` effort, give it at least 64,000 and stream the response.

Also write a code path for the case where no summary comes back. Handling a missing summary is part of the recommended setup, in addition to the larger limit.

The placement rule differs if you later switch to compacting at a token threshold. In that mode, the limit belongs on every request that turns compaction on.